**Questions and answers about the Code with Claude build session on Claude Managed Agents**

**Which Code with Claude session has participants deploy an agent and then debug it live?**
That is the session named "Build a production-ready agent with Claude Managed Agents," listed on claude.com.

**What format does it take?**
The listing calls it a hands-on build session, so the participants carry out the work on the agent.

**Do participants start from an existing agent?**
No. According to the listing, the agent is deployed from scratch, using Claude Managed Agents.

**What kind of agent is the session meant to produce?**
Both the title and the description use the term "production-ready" for the agent that participants deploy.

**Does the session end once the agent is deployed?**
It continues past that point. After deployment, participants debug the agent and monitor it live.

**Where do the debugging and monitoring take place?**
Both activities happen in the developer console.

**Is there a recording?**
The claude.com page for "Build a production-ready agent with Claude Managed Agents" shows a "Watch recording" prompt beneath the session description.